Work items that fail for sessions with memory stores, in a Claude Managed Agents self-hosted setup where a script launches each sandbox, can point to a missing variable. The telltale log line from the SDK worker (Python, TypeScript, Go) is `the work item carried no sessions token`, known in Go as `ErrSessionMemoryNoToken`. It means the worker didn't receive the session's `secret`. One cause is memory not being enabled on self-hosted environments for the organization; the other is a spawn script that needs to pass `ANTHROPIC_WORK_SECRET` into the sandbox.